Which parts of a Compliance API error can a program depend on over time? The answer follows from what the API contract covers. Message text is outside it: an operator can paste a message into a runbook, yet the wording might change later. Status codes and type values are inside it. A handler that routes failures, such as sending missing-scope errors down their own path, should therefore test the HTTP status code together with `error.type`, for example the value `permission_error`.